Two developers, Noor and Piet, are deadlocked over error handling in a Model Context Protocol (MCP) pull request. The comment thread keeps growing, and neither can move forward.

MCP defines an escalation path for technical disagreements, and the first stop depends on where the disagreement happens. For a pull request it is the Maintainer in scope, meaning the steward of that area. In a working group it is the WG Lead (working group lead), and in an interest group it is the IG Facilitator (interest group facilitator). In all three cases the second escalation is a Core Maintainer, and the response time is 5 business days.

Noor and Piet should take their dispute to the Maintainer in scope first, with the options and points of disagreement written down. A Core Maintainer comes second.